**So summarizing keeps more of what happened than pruning does? And if I prune anyway, what should I watch?**

Correct, according to the README of the computer-use-best-practices quickstart in Anthropic's claude-quickstarts repository. Server-side summarization leaves behind a textual account of what happened, while image pruning simply deletes old screenshots outright.

The setting to watch is `cfg.image_prune_min`. Under the default `"interval"` strategy, the number of kept screenshots grows for a while and then drops back to that minimum, an event called a rollover. The README advises keeping `cfg.image_prune_min` high enough that the model still has the visual context it needs once a rollover has happened. Its default value is 3.